**Lab: creating the record first and the Amazon S3 bucket later**

*Goal.* Use the Python SDK to tell Anthropic which S3 bucket you plan to use for customer-owned storage, a feature of Enterprise Frontier Safeguards (EFS, in beta). The call goes to the Claude Admin API and produces an External Storage, which is Anthropic's record of the bucket and not the bucket itself.

*Step 1: decide on the details.* Nothing has to exist in S3 yet, since registration may come before the bucket is created. The values still matter, because the Claude Console fills in your setup file from whatever you register.

*Step 2: run the call.* Authenticate with an `org:admin` access token in `ANTHROPIC_AUTH_TOKEN`, with `ANTHROPIC_API_KEY` unset, and substitute your own values.

```python
import anthropic

client = anthropic.Anthropic()

storage = client.beta.organization.external_storage.create(
    display_name="Claude retention",
    provider_config={
        "type": "aws",
        "account_id": "111122223333",
        "bucket_name": "acme-claude-retention",
        "region": "us-east-1",
    },
)

print(f"id: {storage.id}")
print(f"status: {storage.status.type}")
```

*Step 3: check the output.* The first line shows an identifier that starts with `estrg_`, such as `estrg_01SDCCSbTxrXDpWc1phhtcfK`. Write it down, because later setup steps use it. The second line reads `status: pending_configuration`. In the full response, `type` is `external_storage` and `setup_template_version` is `null`.

*Step 4: think ahead.* Suppose that a colleague later creates the bucket somewhere other than `us-east-1`. Activating the bucket then fails, because the bucket has to be in the AWS region given as `region`. That region must also be one that Anthropic supports, so confirm the choice before you send the request.